**Claude Enterprise here. Token totals jumped after we moved off `usage_report/messages` to the Usage and Cost Analytics API. Double counting?**

Higher totals can be expected. `/v1/organizations/usage_report/messages` leaves out usage from some Claude products, such as Cowork, text chats in Claude, and Claude Code in the terminal. The Usage and Cost Analytics API (beta) counts that usage.

That legacy endpoint and `/v1/organizations/cost_report` are not available to Claude Enterprise organizations. If your integration called them with an Analytics API key, expect a second difference after the move: the Analytics API returns `null` for both `workspace_id` and `api_key_id`. The migration rule about the default workspace appearing under its real ID therefore doesn't apply to you.